To list the pending work for a self-hosted sandbox on Claude Platform on AWS, a caller sends `GET /v1/environments/{id}/work`, and the IAM action that authorizes the call is `GetEnvironment`. Reading the Compliance API's Activity Feed on the same platform takes a different permission. That feed is served at `GET /v1/compliance/activities` and is authorized by the `ListComplianceActivities` action.